The author of a wedding-seating planner knows that `respx` stopped stubbing Claude calls because the `anthropic` Python SDK 1.x uses `httpx2`. She pasted the redirect at the top of one test file, and it runs too late to help.

`httpx2.alias_httpx()` makes `import httpx` resolve to `httpx2`, but under pytest it must execute before `respx`, `pytest-httpx` and the test modules load. An early plugin gives it that position. First comes a small module:

```python
# tests/_alias_httpx.py
import httpx2

httpx2.alias_httpx()
```

Then pytest is told to load it:

```toml
# pyproject.toml
[tool.pytest.ini_options]
addopts = "-p tests._alias_httpx"
pythonpath = ["."]
```

With the alias in place first, the mocking tools patch the module that the SDK really uses. If the project already sets `addopts`, the `-p` option is merged into that value.